Returning from two weeks away, a developer at an online bookstore opens a new session and cannot remember how far her team got in collapsing their specialist agents. She does not want the audit redone from scratch. The single-agent-loop skill in Anthropic's anthropics/single-agent-loop-kit repository handles this with a plan file kept in the repo, `single-loop/PLAN.md`.

The skill tells Claude to start at step 0, the audit, unless that file already exists. When it does exist, Claude reads it and picks up at the first unticked box in its status list, and then at the first unticked item in its worklist, the list of changes to make. If the earlier boxes are ticked and one fold remains unticked in her worklist, that fold is where the work resumes.